Yuki, a data analyst new to the terminal, watched Claude Code restructure a script in a way she disliked. She wanted to step back, and the only word that came to mind was the one that every editor uses for reversing a change.

That word worked. Claude Code 2.1.108 (April 14, 2026) made `/undo` an alias for `/rewind`. An alias is a second name for the same command, so typing `/undo` did what typing `/rewind` did, and Yuki had no need to recall the original name.

A similar pairing had arrived one day earlier. Claude Code 2.1.105 (April 13, 2026) made `/proactive` an alias for `/loop`. When a teammate's notes told Yuki to run `/proactive` and another guide said `/loop`, both referred to one command, provided her installed version was 2.1.105 or later.